**Live identity and fraud data through plain-language requests**

Five categories of live data can be pulled into a Claude conversation with plain-language requests: identities, businesses, transactions, anti-money laundering (AML) screening cases and fraud networks. Applicant onboarding and the creation of verification links are handled the same way. These capabilities are the ones claimed by the Claude marketplace listing for Sumsub, the integration that connects Claude to a user's Sumsub account.